You don't have to write the code for attributing Claude API requests to end customers by hand, because Claude Code can do it. It proposes a plan, changes your code once you approve, and asks permission before making test API requests. Have an engineer review the result. User profile IDs start going out only after you switch on a setting that its final report names. The tool is the `user-profiles` subcommand of the bundled Claude API skill. Once your organization and credentials are ready, update with `claude update`, open the repository that builds your requests, and enter:

```text
/claude-api user-profiles
```